**`@anthropic-ai/claude-agent-sdk/core`**

`@anthropic-ai/claude-agent-sdk/core` is a smaller entry point to the Claude Agent SDK for TypeScript, added in version 0.3.282 for apps that bundle the SDK. It covers query, the MCP tool helpers, session mutations and `resolveSettings`. It uses the zod and MCP SDK packages that the app has installed.

```ts
import { query, resolveSettings } from '@anthropic-ai/claude-agent-sdk/core'
```